The owner of a building firm in Bari is comparing tools and has one question for each: which papers does it cover between the first estimate and the end of the job?

For Plintify, a plugin for Claude, the marketplace listing answers with a list. It names the computo metrico, the bill of quantities, drawn from the project's papers. It names the capitolato, or specifications, and the documents known as POS and SAL. It also covers the verbale dei nuovi prezzi, the report on new prices, and the cronoprogramma, the works schedule. The list closes with the closure of the construction site and with PriMus computi in XPWE format. According to the listing, these documents carry the format of whoever issues them, so the owner can check each item against the papers his firm issues.